Results from Sunday's marathon are due online, but the agent repairing the timing site's import code has gone quiet after using up its $25.00 allowance. The developer would like the same run to pick up where it stopped.

In Claude Managed Agents (beta header `managed-agents-2026-04-01`), a session that hits its spend cap pauses its work at `budget_reached`. Updating the budget is what gets it moving: once an update is accepted, the paused work resumes. With cURL:

```bash
curl -X POST https://api.anthropic.com/v1/sessions/$SESSION_ID \
  -H "Content-Type: application/json" \
  -H "x-api-key: $ANTHROPIC_API_KEY" \
  -H "anthropic-version: 2026-10-21" \
  -H "anthropic-beta: managed-agents-2026-04-01" \
  -d '{ "budget": { "type": "limit", "max_list_cost": { "amount": "4000", "currency": "USD" } } }'
```

`"4000"` is a number of cents, so the cap becomes $40.00. One condition applies: the new `max_list_cost` must exceed the list cost that the session has consumed so far. Sending `{ "budget": null }` would remove the cap, but permanently.